**Decision Guide: Before Turning Off Zoom Video SDK BYOS**

With BYOS (Bring Your Own Storage), the Zoom Video SDK writes cloud recordings directly to your Amazon S3 bucket. Each recording has two components: the metadata, which Zoom keeps in its portal, and the recording files, which sit in your bucket. The answers below follow the BYOS guide in the partner-built Zoom plugin of Anthropic's knowledge-work-plugins repository.

**Will the recording files be lost?** No. Toggling BYOS off leaves the files in S3 unaffected, and so does deleting a storage location.

**Will the metadata be lost?** Yes. Either action deletes the metadata from the Recordings page, and the guide warns that the removal is permanent.

**Can portal playback be brought back by adding the bucket again?** No. Re-adding the same storage location won't restore playback in the Zoom portal. If you still need to play these recordings in the portal, neither action is safe to take.

**When should deletion happen?** The guide's best practices say to delete during off-peak hours, in order to avoid incomplete uploads.

**What protects the files themselves?** The recording files are managed by you and AWS, and the guide lists three practices for that side:

- Enable S3 encryption, using SSE-S3 or SSE-KMS.
- Enable bucket versioning for recovery.
- Audit IAM roles regularly for least privilege.

One further limit applies to deleting a storage location: the only storage location cannot be deleted, so another has to be added first.